**Briefing: the Plaud plugin for Claude**

Plaud is a plugin listed in the Claude marketplace at claude.com/marketplace/plugins/plaud. Its one-line description reads: "Search and extract insights from your Plaud recordings." The plugin links the voice recordings that a user has in Plaud AI to Claude, so that the user can ask about those recordings in a conversation. The marketplace page carries an "Add to Claude" link.

**What the listing says a user can do**

The marketplace listing names five activities and says that all of them take place through natural conversation:

1. Browse the recording library.
2. Read transcripts.
3. Get AI summaries.
4. Extract action items.
5. Draft follow-up emails.

The first two activities give access to the recordings and their text. The remaining three involve material derived from a recording: a summary, a set of action items or an email draft.

**Tools**

A tool is a named operation that the plugin makes available to Claude. The Plaud plugin provides five of them:

- `list_files`
- `get_file`
- `get_note`
- `get_transcript`
- `get_current_user`

Four of the five names start with `get_`, and `list_files` is the single exception. The count of tools matches the count of activities, but the two lists do not pair off by name. No tool is named for action items or for email, for example, although the listing includes both among the things a user can ask for.